# Troubleshooting: Claude Code loads the wrong skill, misses one, or runs one unasked

Skills in Claude Code are markdown files that extend Claude's toolkit. Some are reference material, like an API style guide, and others are workflows started with `/<name>`, like `/deploy`. You can write your own in addition to bundled ones such as `/code-review`, `/batch`, and `/debug`.

## Symptom: the wrong skill loads, or a useful one is ignored

**Cause.** For a model-invocable skill (one that Claude may load by itself), the default is that only the name and description load at session start. Claude sees these in each request, while the full content stays out of the conversation until you invoke the skill or Claude loads it. This keeps context cost low until use. Claude decides which skills are relevant by matching your task against the descriptions, so descriptions that are vague or that overlap may lead it to the wrong skill or past a helpful one.

**Fix.** Rewrite the descriptions so that each one is specific and distinct from the others. When you already know which skill you want, type `/<name>`, which tells Claude to use that skill.

## Symptom: a skill with side effects runs without being named

**Cause.** The skill is model-invocable, so Claude can load it automatically when its description matches the task.

**Fix.** Make it user-only by adding this setting to the skill's frontmatter:

```yaml
disable-model-invocation: true
```

Nothing from the skill loads until you invoke it, so its context cost before then is zero. The setting is recommended for skills with side effects because they then run only when you name them.